Some applications rewrite an earlier turn of a conversation and then resend the history with the model's prior thinking blocks included. With Claude Haiku 5.5, such an edit invalidates the thinking blocks being replayed. Code carried over from Claude Haiku 4.5 that alters history can break for this reason. The behavior is called preserved thinking.